# Cost review memo: where a multiagent Claude Managed Agents session spends tokens

**Scope.** This memo covers an agent in Claude Managed Agents (beta, header `managed-agents-2026-04-01`) that is allowed to involve other agents and models.

**The three options.** The agent a session runs can pass work along in two ways. It can delegate tasks to subagents and read each report, or it can write a dynamic workflow, a program that runs many agents in the background and combines their results. Separately, it can keep the work and consult an advisor model for guidance.

**Workflow spend.** Dynamic workflows are the fit for most multi-agent work, including audits, migrations, deep research and cross-checking, and more generally anything with many pieces, parallel steps or a long duration worth shortening. Every agent in a run uses tokens. Recommendation: set a session budget, which caps the session's spend with workflow runs included. The amount is given in cents, so "500" is $5.

**Advisor spend.** Advisor consultations are billed at the advisor model's rates. Only the session's primary thread can consult the advisor, and it does so mid-turn while continuing the task itself. This option suits work that one agent should do, with outside judgment at key moments such as planning or a final review. Advisor models are not available on Amazon Bedrock, where the `multiagent` block takes only the `coordinator` type.

**Who controls what.** The developer determines which of the three options are available and can restrict the agent to a list of named agents. The timing belongs to the agent, which decides when to use what it has been given. Recommendation: state in the system prompt when a workflow run is appropriate, since the prompt is the place to guide that choice.